Whether your organization requires Trusted Devices decides if Claude Code Remote Control, the feature for continuing a local session from another device, works with `DO_NOT_TRACK` or `DISABLE_TELEMETRY` set. With that requirement in place, unset the variable everywhere it is defined. Without it, Remote Control remains available on Pro, Max, Ultra, Team, and Enterprise plans, as long as neither `DISABLE_GROWTHBOOK` nor `CLAUDE_CODE_DISABLE_FEATURE_FLAGS` is set. Claude Code v2.1.154 through v2.1.282 behave differently and block Remote Control when either variable is present.